**Schema notes: loading Claude Code Analytics API records into a cost table**

A platform team stores daily records from the Claude Code Analytics API in its warehouse so that finance can watch Claude Code spending patterns and assign costs to teams or projects, a common use of the API. These notes explain four columns.

**`usage_date`.** The loader requests one day at a time with `starting_at`, formatted as YYYY-MM-DD. That value stands for UTC midnight, and the returned `date` is a UTC timestamp such as `2025-09-08T00:00:00Z`. The column is documented as a UTC day so that nobody reads it as an office's local day.

**`actor_label`.** Two sources feed this column. A `user_actor` is someone who authenticated through OAuth, the usual case, and supplies `email_address`. An `api_actor` authenticated with an API key and supplies `api_key_name`. The team keeps its own lookup table that maps both email addresses and key names to a team or project, because a join on email alone would drop every `api_actor` row.

**`customer_type`.** The value is copied unchanged and is either `api` or `subscription`. The loader keeps both kinds of row, since each describes usage authenticated against the company's Claude Console organization. A `subscription` row is not usage from a claude.ai plan sign-in, which this API does not return.

**`estimated_cost_cents`.** This is the sum of the per-model estimates, which are in US cents:

```python
cents = sum(m["estimated_cost"]["amount"] for m in record["model_breakdown"])
```

An `amount` of 113 is $1.13. One actor can have several records on the same day, so finance queries group by `usage_date` and `actor_label` and add the rows.